Consider a company that serves its Messages API traffic from Claude Opus 4.7 under a commitment and now wants to adopt `claude-opus-5-6`. Its capacity forecast for the new model has to be drawn up without Priority Tier. A commitment holder on Claude Opus 4.1, 4.5, 4.6 or 4.8 is in the same position. Had the company been on Claude Opus 5, Claude Opus 5.5 or one of the Sonnet starting models, the Claude Opus 5.6 migration checklist wouldn't list the Priority Tier step for it.